`claude --cloud`, when run with feature-flag fetching on, lets Claude Code bundle your local repository and upload it for the cloud session. It does this, for example, for a repository that has no git remote, or for a github.com repository without the Claude GitHub App, even if you connected GitHub with `/web-setup`. With the HIPAA configuration applied, Claude Code refuses to upload a local repository.